Members of a logistics company's Claude Enterprise organization notice a pause after attaching files on claude.ai. The developer who built the company's screening server wants to know where that pause comes from.

The pause is part of a file check, the Inference hooks beta that lets an AI security server rule on uploads. With **Check files** and **Enforce verdicts** on, outside shadow mode and inside the rollout percentage, a covered upload follows this order:

1. Anthropic checks the file against the organization's size limit.
2. Anthropic reads the file's sensitivity labels.
3. Anthropic sends the server a request called a file frame, and the upload waits.
4. The server returns a verdict within the **File verdict timeout (ms)** that the organization set.

The upload is held while her server decides, so her server has to answer inside the configured **File verdict timeout (ms)** value.